Separating Claude's reasoning from its answer in a Go program means checking the type of each item in the Claude API response. Reasoning is read from the `Thinking` field of an `anthropic.ThinkingBlock`, while the reply is read from the `Text` field of an `anthropic.TextBlock`.

```go
resp, err := client.Messages.New(context.Background(), params)
if err != nil {
    log.Fatal(err)
}
for _, block := range resp.Content {
    switch b := block.AsAny().(type) {
    case anthropic.ThinkingBlock:
        fmt.Println("reasoning:", b.Thinking)
    case anthropic.TextBlock:
        fmt.Println("answer:", b.Text)
    }
}
```

The Anthropic Go SDK method that the type switch runs on is `AsAny()`.